**What's stronger than container sandboxing for agents?**

Hardware isolation with confidential computing, which Anthropic's guide "Zero Trust for AI agents" places at its Advanced tier for resource boundaries. Agents are deployed in hardware-isolated environments built on technologies like AMD SEV or Intel TDX. MicroVM architectures run on lightweight hypervisors, and attestation verifies the integrity of the execution environment. According to the guide, this ensures that not even the host operating system can inspect agent workloads or tamper with them. Advanced is aspirational for most organizations, but the guide treats it as the baseline for high-risk deployments or stringent regulatory requirements.